A tutoring company's operations lead has just finished setting up a phone agent to handle enrollment questions. She does not want parents to be the first people who find its mistakes, so she wants a trial run before real callers reach it.

The Vapi MCP connector, listed in the Claude marketplace, supports testing a Vapi voice agent before it goes live. Claude can do three things in sequence inside her Vapi account: create simulations, run them against her agent, and review the results. She describes the kinds of calls she wants to try, Claude sets up and runs the simulations, and the results show how the agent handled them. Because the same connector can also update assistants' prompts, any fix can follow from what the review turns up.